**Installation settings and shares**

Installation settings and shares are the two mechanisms that say who can use a Claude Enterprise plugin. Installation settings apply when the plugin's `owner.type` is `organization`; the Plugins API can read them, set them for the whole organization or one group, and remove them. Shares apply when `owner.type` is `user`, meaning the plugin sits in a member's personal marketplace. Only that member manages the shares, in claude.ai, and the API offers them read-only through `GET /v1/organizations/plugins/{plugin_id}/shares`.